**Does Claude receive my voice or a transcript when I dictate?**

*I assumed that when I dictate in the Claude mobile app, my recording itself is the prompt that Claude answers. Is that how it works?*

Not quite: the prompt is text. Dictation on the Claude mobile apps lets you speak a prompt, and it works in two steps. First, your spoken words are converted to text. Then that text is used to prompt Claude as if you had typed it out. If you say "Suggest three names for a bakery," Claude is prompted with those written words, the same as if you had entered the sentence on your phone's keyboard.